**Where task budgets are not available**

Task budgets give Claude an advisory token allowance for an agentic loop through `output_config.task_budget`. They are a beta feature of the Messages API, used with a supported model and the `task-budgets-2026-03-13` header. Three Anthropic products don't offer them: Claude Code, Cowork, and Claude Managed Agents. For Managed Agents there is a different mechanism for capping spend, called session budgets.